"Warranty stuff" is how a developer at a bicycle retailer summarized the instructions she bundled for her support agent. The summary names a topic but says nothing about the job or the moment to do it.

The bundle is an Agent Skill, a reusable set of instructions that Claude uses when relevant, and the summary is the `description` field in the frontmatter of its `SKILL.md` file. That field must state two things: what the Skill does, and when Claude should use it. It must also be non-empty, stay within 1,024 characters and contain no XML tags.

She rewrites it with the action first and the trigger second:

```markdown
---
name: warranty-claims
description: Checks bicycle warranty coverage and drafts claim replies. Use when a customer reports a broken part or mentions a warranty.
---
```